"One-value enums are constants" is the name of one change in the move of the Claude API from API version `2023-06-01` to `2026-10-21`. It concerns required fields that can hold only one value. Earlier SDK versions gave each such field its own enum type with a single member. Those types are deleted, and the fields are constants. The C#, Go, Java, PHP, and Ruby SDKs are affected, along with one flag of the `ant` CLI. What the SDK sends and reads as JSON stays the same.